The catalog refresh in the `seo-ai-visibility` skill, a bulk product-rewriting pass in Anthropic's Small Business plugin, has two connected paths: Shopify and Wix. Wix exposes a full read/write site API, so a bulk catalog and site refresh applies there directly, the same way it does on Shopify. Scoring, revenue ordering and batch gates (the approval required for each batch) are identical on both platforms. With neither connection, the skill takes a product CSV export and returns a corrected CSV for import, scored and rewritten the same way.